A bioinformatician leaves Claude Code refactoring an analysis pipeline overnight with nobody watching. He wants it to keep retrying when requests are turned away, but he also wants a ceiling on how long it waits.

The retrying is the job of unattended retry mode, which Claude Code names `CLAUDE_CODE_RETRY_WATCHDOG`. It waits out 429 errors and 529 errors, the latter being the code for an overloaded request. Claude Code 2.1.295 added a companion that limits how long this mode waits those errors out:

```
CLAUDE_CODE_RETRY_WATCHDOG_MAX_WAIT_MS
```

He uses the two together. `CLAUDE_CODE_RETRY_WATCHDOG` is the mode that does the waiting, and `CLAUDE_CODE_RETRY_WATCHDOG_MAX_WAIT_MS` caps the wait on 429 and 529 errors.